Wanting only one person's on-machine Claude sessions, or one linked organization's, a Claude Enterprise reviewer will find no request parameter for it. Results span all linked organizations readable by the key, can be restricted by time only, and describe sessions through metadata without including any transcript. That is the design of the Compliance API's local session list, `GET /v1/compliance/apps/sessions/local`. The remote session list is the one that accepts organization and user filters.